**Why a posted review reply is permanent**

A reply to a customer review stays up, is visible to the public, carries the business owner's name, and is seen by each later customer who comes across that review. If it goes out before the owner has approved it, no later run can take it back. That is the reasoning given in the gotchas file, a list of common mistakes that accompanies the review-reputation skill in Anthropic's Small Business plugin.